The k12-check-for-understanding skill, in Anthropic's anthropics/k12-teacher-skills repository, shows with a multiplication example how to repair an ambiguous stem (the question text) by naming the property the answer depends on. The wording "Which expression matches the picture?" leaves the reversed factor order open as a second defensible answer. Rewriting it as "Which expression shows the number of groups times the size of each group?" rules out that reversed order, and the distractor can stay among the choices.